**I'm defining a type for the compliance artifact metadata response. What keys come back?**

A 200 response from the Claude API endpoint `GET /v1/compliance/apps/artifacts/{artifact_version_id}` is a single JSON object with eight fields: `id`, `artifact_type`, `claude_chat_id`, `created_at`, `md5`, `size_bytes`, `title` and `version_id`. With placeholder values, it has this shape:

```json
{
  "id": "id",
  "artifact_type": "artifact_type",
  "claude_chat_id": "claude_chat_id",
  "created_at": "2019-12-27T18:11:19.117Z",
  "md5": "md5",
  "size_bytes": 0,
  "title": "title",
  "version_id": "version_id"
}
```

Model `size_bytes` as a number, `artifact_type` and `title` as strings that may be null, and the remaining five as strings. There is no field for the artifact's content in this object.